**Dispatch**

Dispatch was a Claude Cowork feature that Anthropic released the week before it announced computer use in Claude Cowork and Claude Code. By the time of that announcement, Dispatch was also available in Claude Code. It gave the user one continuous conversation with Claude from phone or desktop: a task could be assigned on the phone, and the finished work opened later on the computer. Dispatch in Claude Cowork was later retired.